CMEK keys are hosted outside Anthropic, in a cloud provider's key service. CMEK stands for customer-managed encryption keys, the feature in which your key wraps the data keys Anthropic uses on your stored data. Three hosts are available for the key: AWS KMS, Google Cloud KMS, and Azure Key Vault. Whichever one you pick, the cloud provider might bill you for the key.